An agent defined in code with the TypeScript Agent SDK can carry its own opening user message, which gets submitted automatically as the first user turn. This happens on one condition: the agent is running as the main thread agent. The opening text is set through the optional `initialPrompt` string on the agent's `AgentDefinition`, separate from the system prompt that goes in `prompt`.

```typescript
const agent: AgentDefinition = {
  description: "Use for build checks",
  prompt: "You check builds.",
  initialPrompt: "Start by checking whether the project builds."
};
```